A freelance developer has been hired to add live video lessons to a music school's Android app, and before writing any code she wants a rough map of which parts talk to which. The partner-built Zoom plugin for Claude, kept in Anthropic's knowledge-work-plugins repository on GitHub, gives such a map in the Android architecture concept of its Video SDK skill.

The Android UI layer calls one component, labeled "Session ViewModel / Controller". That controller has two outgoing connections. One goes to the Zoom Video SDK for Android, and the other goes to a Token API, the service that leads on to a server-side JWT signer. In this layout the screens call neither the SDK nor the Token API directly. For her lesson screen, a button press goes to the session controller, which decides whether to request a token or call the SDK.